A data engineer's company restricts which folders Claude may use. She works in a Linux distro under WSL, and her Code session there will not start. Her administrator also wants to know what such a session can see.

In Claude Desktop on 3P (third-party deployments), the folder restriction is the key `allowedWorkspaceFolders`. A WSL session running under it needs two programs in the distro, bubblewrap and socat, so she should install both.

The administrator should note two limits. Shell commands in that session can read the Windows drives mounted under `/mnt`. In addition, Claude Code's server-managed settings, among other sources, can remove both the session's sandbox and `blockReadsOutsideWorkingDirectories`, the setting that hides those drives apart from listed `/mnt` folders. On a device with any managed configuration, WSL sessions also require a machine-wide `disableWslSessions` value of `false` in `HKLM`.